Claude, not the person who uses the plugin, is the intended reader of a skill's body. An author filling in a `SKILL.md` file for a Claude Cowork plugin should therefore write instructions that Claude will follow and avoid producing user-facing documentation there. Anthropic's create-cowork-plugin skill, kept in the cowork-plugin-management plugin of the knowledge-work-plugins repository, states this rule among its best practices under the heading "Skills are for Claude".